**Worked example: letting Claude upload a task file from Python**

An agent built on the beta browser toolset in Anthropic's Python SDK must attach a file to a web form. `MyBrowser` is the driver class, it implements `file_upload`, and `backend` is the object it uses to operate the browser.

Out of the box the upload can't happen. The `file_upload` member starts disabled, and when `file_policy` is absent the SDK rejects each upload that names a path or a document ID. The fix is to place the task's files, and only those, in one directory and declare it as the upload root. A `confirm` callable, which approves or refuses calls, is required too:

```python
from anthropic.tools.browser import BetaConfirmContext, BetaLocalFilePolicy


def make_confirm():
    def confirm(context: BetaConfirmContext) -> bool:
        if context.member != "file_upload":
            return True
        return ask_user("Allow file_upload?")  # your own prompt function

    return confirm


browser = MyBrowser(
    backend,
    configs={"file_upload": {"enabled": True}},
    confirm=make_confirm(),
    url_policy=url_policy,
    file_policy=BetaLocalFilePolicy(
        upload_roots=["/task/uploads"],
        download_dir="/task/downloads",
        expose_download_paths=False,
    ),
)
```

The prompt is simplified; a real one shows the member, the page URL, and the call's input, with characters outside printable ASCII escaped. `url_policy` is your function that vets `navigate` URLs.

Consider two requests. A regular file at `/task/uploads/form.pdf` lies inside the root and passes the path check. A symlink at `/task/uploads/link` that points outside the root is refused, since the SDK follows symlinks while resolving the path and tests where it ends up.

All of this assumes a local browser. `BetaLocalFilePolicy` inspects the filesystem of the process running the SDK, so a browser that doesn't share that filesystem, such as a remote or hosted one, gets no protection from it and needs a different approach.